**`bundle exec rake` in anthropic-sdk-ruby**

`bundle exec rake`, run by itself with no task name in the anthropics/anthropic-sdk-ruby repository, shows all runnable commands. That repository holds the Anthropic SDK for Ruby, and its CONTRIBUTING.md gives the command in this form:

```bash
$ bundle exec rake
```

The same guide also uses rake with a task name, as in `bundle exec rake test` for the tests and `bundle exec rake docs:preview` for previewing the documentation.